A university research lab has a mix of machines: the principal investigator works on a Mac, two graduate students use Linux workstations, and the lab administrator has a Windows laptop. Tomás, the student who looks after shared tooling, wonders whether a cloud infrastructure plugin will mean tracking down a separate package for each operating system.

For the StackQL MCP Server plugin in the Claude marketplace, one package covers all three. The plugin is listed as a SQL-native query and provisioning engine for cloud infrastructure, and its listing calls it a multiplatform bundle. The bundle contains three sets of binaries: darwin (the one for the Mac), linux and windows.

The choice among them falls to the host, meaning the application that loads the plugin. The listing says the host selects the binary via `platform_overrides`. Tomás can therefore point all four colleagues to the same StackQL MCP Server bundle.